An IT lead at a genomics startup on a Team plan was asked by her lab director what happens to prompts and file contents once they leave a researcher's laptop. The lab had used the Claude Science desktop app, software that runs on the organization's own computers and calls Claude models that Anthropic provides.

For Team and Enterprise organizations, Anthropic processes the data it receives from the app under the Data Processing Addendum, and the data is encrypted at rest and in transit. Requests to Claude are kept as model-call logs, which follow Anthropic's commercial data retention policy. That policy keeps content longer in two cases: when automated trust and safety systems flag it, and when the law requires it.

Access to the standalone app ended on December 16, 2026 (January 8, 2027 for Enterprise), and Claude Science is now in Claude.